`GIT_NO_REPLACE_OBJECTS=1` is the setting Claude Code applies to the git commands that check out files for a worktree it creates, and any value you exported for the variable is ignored. In a repository that uses `git replace`, the files therefore hold the original objects' content, not the replacements named by `refs/replace/` entries. For the replaced content, create the worktree yourself and start Claude Code inside it:

```bash
git worktree add ../project-feature-a -b feature-a
cd ../project-feature-a
claude
```